**Do I have to read the grader's verdict and relay it to the agent between rounds of a Claude Managed Agents outcome?**

No relay code is needed. In the outcome loop of Claude Managed Agents (beta), the grader evaluates the agent's artifact against your rubric, the markdown list of criteria you supplied. It then returns an explanation in one of two forms: a summary of which criteria passed or failed, or a confirmation that the artifact satisfies the rubric. That explanation is handed back to the agent as feedback for its next iteration.

Suppose the rubric requires a separate "Assumptions" sheet and the first workbook lacks one. The failed criterion is part of what the explanation summarizes, and the agent receives it before revising.